`"citations": {"enabled": true}` in a web fetch tool definition allows Claude to cite specific passages from the documents it fetches. Without it, web fetch citations are off, because they are optional and disabled by default. The web search tool behaves differently: its citations are always enabled. The `citations` setting is part of the Messages API tool definition and is not offered for web fetch in the Claude Managed Agents toolset.

```json
{
  "type": "web_fetch_20250910",
  "name": "web_fetch",
  "citations": { "enabled": true }
}
```